**Claude Code channels on Pro, Max, and Ultra plans**

Pro, Max, and Ultra plans include access to Claude Code channels without the `channelsEnabled` managed setting. A channel is an MCP server that pushes events, such as Telegram or Discord messages, into a running session, and the feature is in research preview. Availability doesn't start a channel on its own, though. Users on these plans opt in for each session by launching with `--channels` and naming an installed plugin:

```bash
claude --channels plugin:fakechat@claude-plugins-official
```